A product manager at a small meditation-app studio spends Monday mornings on three separate chores: adding rival apps to a watch list, reading store reviews to learn what users dislike, and hunting for search terms the app could rank for. She wants to do this analyst work from within Claude.

AppFollow AI Toolkit, a plugin listed in the Claude marketplace, covers these three jobs. Its listing describes it as analyst workflows for finding and tracking apps, understanding what users complain about, and finding keyword opportunities. The workflows run over the AppFollow MCP, the Model Context Protocol connection through which Claude calls AppFollow's tools. Access uses the user's own OAuth-authenticated session, so the product manager works under her own AppFollow sign-in. She installs the plugin with the "Add to Claude" button on its marketplace page.